The Messages API is where context editing is offered on Claude Platform. Context editing clears selected content, either tool results or thinking blocks, from a growing conversation history. Its status on the Messages API is beta, and its model support is all models. That status and coverage are identical on each supported platform: the Claude API, Amazon Bedrock, Amazon Bedrock (bedrock-runtime), Claude Platform on AWS, Claude Models on Google Cloud (Anthropic managed and Google managed), and Microsoft Foundry.